Texas, Florida and Illinois appear in the state Medicaid policy checklist of the fraud-detection skill in Anthropic's anthropics/healthcare repository as states whose PDFs the command-line tool curl can fetch without a login. According to the checklist, Texas publishes its provider manual, the TMPPM, as monthly per-chapter PDFs on tmhp.com. Florida's AHCA issues its 59G-4 coverage policies as about 80 per-service PDFs. Illinois HFS offers Chapter-200 handbooks as per-specialty PDFs numbered A-200 to T-200, and that index leaves out HCBS (home- and community-based services) waivers.